`ZoomMtg.join()` in the Zoom Web SDK accepts a `zak` parameter, which carries the ZAK token (Zoom Access Key) for an authenticated join. The JWT `signature` is still passed, since it is always required, together with `sdkKey`, `meetingNumber`, `passWord` and `userName`. The Zoom plugin for Claude gives this example for a meeting bot:

```javascript
ZoomMtg.join({
  signature: signature,      // JWT signature (always required)
  sdkKey: clientId,
  meetingNumber: meetingNumber,
  passWord: password,
  userName: "Meeting Bot",
  zak: zakToken,             // ZAK token for authenticated join
  success: (success) => console.log('Joined'),
  error: (error) => console.error(error)
});
```